**Decision guide: does the Revolut X plugin for Claude cover this request?**

Revolut X is a crypto plugin in the Claude marketplace with 15 listed tools. The questions below help sort a request against that list.

**Is the request about the live market?** If so, it falls within the plugin's description, which says Claude can read the live market catalog, tickers, candles, order-book depth and public trades. Six tools serve market data, and their names line up with those categories:

- For the catalog of currencies and trading pairs, look to `revx_get_currencies` and `revx_get_pairs`.
- For tickers, or current price summaries, there is `revx_get_tickers`.
- For candles, which summarize price movement over an interval, there is `revx_get_candles`.
- For order-book depth, meaning standing buy and sell orders by price, there is `revx_get_order_book`.
- For public trades, there is `revx_get_all_trades`.

**Does it mention transactions, sub-accounts or trading volume?** The tool list has names for each of these: `revx_get_transactions`, `revx_get_transaction`, `revx_get_sub_accounts` and `revx_get_trading_volume`.

**Does it ask Claude to act on what the market shows?** Here the answer is no. Placing an order, replacing one and cancelling one are all excluded by the plugin's listing. None of the 15 tools departs from the `revx_get_` prefix, and each of them only looks up or reads data. A user who reviews candles and order-book depth with Claude and then decides to buy or sell cannot submit that order through this plugin.